Hana runs reporting for an online bookshop. She wants Claude's sessions to query a sales dataset in BigQuery and drop finished reports into one Cloud Storage bucket. The requests pass through Claude Code's self-hosted Agent Proxy, which attaches tokens made as its own Google Cloud identity, so that identity's roles decide what data sessions reach.

She grants access per bucket or dataset and avoids admin roles: one grant on the sales dataset and one on the reports bucket. Dataset access alone isn't enough for running queries, so she also grants BigQuery Job User on a project. Because sessions can write to the reports bucket, she turns on uniform bucket-level access and public access prevention for it.